The `is_error` flag, set to `true` on a `tool_result` block, covers two cases in Claude API tool use: a client tool that failed when your code ran it, and a tool call from Claude that was invalid. The flagged block is still a normal answer to the `tool_use` block it references. Claude might respond by issuing a new `tool_use` block for the same tool, so cap the number of retries that your loop permits.